The `<database>` and `<role>` placeholders in a Kubernetes backup test for self-hosted Claude Managed Agents both come from one connection string. Before using that string, make two edits: drop any password, since you'll be prompted for it, and repoint any certificate path at a local copy of the certificate. The string itself is in the server values file under `migrate.database.url`, or under `database.url` when the migrate value is unset.